The bash tool in the Claude API does not stream command output. Claude requests a command in a `tool_use` block, and the application runs it in its own bash session. Claude receives none of the output while the application is holding it. The output reaches Claude at one point only: when the application sends its next request containing the `tool_result` block for that command.